The Zoom plugin's video-sdk skill, a partner-built part of Anthropic's knowledge-work-plugins repository, offers three points of design guidance for apps built on the Zoom Video SDK Flutter wrapper. It advises keeping event-to-state mapping centralized. SDK enums and errors should be treated as versioned contracts. Helper calls should be isolated behind adapter methods, which the skill says makes upgrades easier.